**Q: I remember that `can_use_tool` only worked through `ClaudeSDKClient`. Do I have to restructure my simple `query()` script just to approve tool calls?**

That restriction is out of date. Version 0.2.140 of the Claude Agent SDK for Python made `can_use_tool`, the permission callback, work with `query()` and with string prompts, not just with `ClaudeSDKClient`. To support this, stdin is kept open so the CLI can send its permission requests over the control protocol. On 0.2.140 or later, your script can keep calling `query()` with a plain string prompt and still use the callback.